**Q: I've always labeled interview quotes by role rather than by the person's name, and treated them as support for a conclusion rather than the conclusion itself. Does Anthropic's synthesize-research skill agree?**

Yes, on both counts. The synthesize-research skill in Anthropic's product-management plugin says to attribute a direct quote to a participant type, not a name. Its illustration is "Enterprise admin, 200-person team" in place of "Sarah". It also states that "A quote is evidence, not a finding," and that the finding is the researcher's interpretation of what the quote means. On choosing quotes, the skill wants verbatim statements that powerfully illustrate a point, and it says good ones are specific and vivid rather than generic.